Before Claude goes live for an organization, administrators have identity, security and access work to close out. On identity, they read the important considerations for identity management, verify the domain, then configure and test single sign-on (SSO), and set up user provisioning. On security, they finish a review with IT and information security teams, write down data retention policies, and configure access to the Compliance API and Audit logs. Connectors also need to be set up, admin roles assigned, and Claude Code seats configured. These tasks make up the pre-launch checklist for Claude Enterprise.